Export from an Anthropic organization to an OpenTelemetry destination stops if the destination is deleted and the API refuses its replacement. That can happen when Terraform is used to get an enabled destination in place of a disabled one, since the old destination is removed before the new one is created. The documentation for `anthropic_telemetry_destination` in Anthropic's Terraform provider attaches this warning to the command `terraform apply -replace`.